**I review all kinds of agreements and want Claude to pull the same categories each time. Is there a starter prompt I could borrow?**

The guided legal summary prompt from the Claude Cookbook guide "Summarization with Claude" (August 2024) fits that need. It names five aspects and asks for bullets under each, with `{text}` standing for your document in a Python f-string:

```python
prompt = f"""Summarize the following legal document. Focus on these key aspects:
1. Parties involved
2. Main subject matter
3. Key terms and conditions
4. Important dates or deadlines
5. Any unusual or notable clauses
Provide the summary in bullet points under each category. Wrap your entire summary in <summary></summary> tags.
Document text:
{text}
"""
```

The guide sends it to `claude-sonnet-5-5` through the Messages API with `stop_sequences=["</summary>"]`, so generation ends when the tagged summary closes.